**Q: How far out does the initiating-coverage report template project a company's financials?**

The report template of the initiating-coverage skill, part of the equity-research plugin in Anthropic's anthropics/financial-services GitHub repository, calls for forward projections covering 3-5 years. Its Projected Financial Model table has five estimate columns: 2025E, 2026E, 2027E, 2028E and 2029E. Four dollar lines run down the side, each in millions and each paired with a percentage row. Revenue comes with growth %, gross profit with margin %, EBITDA with margin %, and free cash flow (FCF) with FCF margin %. The cells hold placeholders such as [X] and X%, to be filled in for the company being covered.